**An operator skipped past the session she wanted. Can my CLI rewind one screen without starting over?**

For sessions, yes. `GET /v1/sessions` is currently the only Claude Managed Agents (beta) endpoint that supports backward pagination. Its responses include `prev_page`, a cursor for the previous page, which is `null` on the first page. Send that value back in the `page` query parameter:

```http
GET /v1/sessions?page=<prev_page value>
```

Keep `order` the same as in the request that produced the cursor, or the call returns 400. The SDKs won't take this step for you: their auto-pagination follows `next_page` and moves forward only, so your CLI has to read `prev_page` and pass it as `page` itself. Other list endpoints omit `prev_page` entirely.